Every night, an e-commerce catalog team generates thousands of product descriptions in bulk with Claude Sonnet 5.5. Some jobs are configured to run in the US and the rest can run anywhere, so a developer wrote a script that sorts the jobs into two piles and submits them as separate batches.

The sorting step isn't needed to mix the two values. The Claude Batch API supports `inference_geo`, the parameter that controls where model inference runs, and each request in a batch can specify its own value. One batch can therefore hold requests with `inference_geo: "us"` next to requests with `inference_geo: "global"`. The parameter works on Claude 4.6 and later models, which includes Claude Sonnet 5.5. If the workspace restricts geos through `allowed_inference_geos`, the values she uses need to be in that list.